Non-standard capabilities that a Model Context Protocol (MCP) server is still treating as experiments have a dedicated place in the 2026-07-28 schema. The server lists them as string keys, and every key maps to a JSON object, typed `{ [key: string]: JSONObject }`. A server with nothing of this kind can omit the map, since it is optional. Its name is `experimental`, and it sits in `ServerCapabilities`, the server's description of what it supports.